**It's Friday evening and our Enterprise Frontier Safeguards bucket has stopped working. Can the fix wait until Monday?**

Waiting risks losing data, so tell your Anthropic account team now. For Enterprise Frontier Safeguards (EFS, in beta) on Claude Platform on AWS, Anthropic can't write data to your bucket for as long as the failure lasts. The recovery window is short: about 1 day after that data was sent, Anthropic deletes whatever it hasn't recovered.

The clock runs from when the data was sent, not from when you noticed the problem. Data sent on Friday evening reaches that point around Saturday evening, well before Monday. Report any bucket failure to the account team as soon as you spot it.